**The Resource Model of Claude Managed Agents**

Claude Managed Agents, Anthropic's suite of composable APIs for building and deploying production-grade agents, organizes everything around three primary resources: agents, environments, and sessions.

An *agent* is a configuration. It consists of a model, a prompt, a set of tools, and the guardrails placed around them.

An *environment* is the execution context in which the agent runs. It covers the sandbox container, the networking rules for that container, and the packages pre-installed in it. An environment can be hosted on Anthropic's cloud or on infrastructure the customer controls.

A *session* is one run. It pairs an agent with an environment and receives its own isolated sandbox instance. The full event history, the sandbox state, and the outputs of a session are persisted server-side, which lets long-running work pause, resume cleanly, and be traced step by step after the fact. Since the first two resources are defined once, a team can run many sessions against the same configuration as its workload grows.

The choice of where an environment lives follows from the design principle Anthropic calls decoupling the brain from the hands: the harness that calls Claude runs apart from the sandbox where code executes. By default, a team can delegate both orchestration and tool execution to Anthropic-managed cloud containers. A team that wants control over tool execution can use self-hosted sandboxes instead, which can sit inside its Virtual Private Cloud (VPC), so the agent's code, filesystem, and network egress never leave its environment.

Further capabilities of the service include multiagent orchestration, permission policies, webhooks, and outcomes, which let an agent grade its own work against a rubric.